Guidance for Claude Code during a language migration comes from two places in the Claude Code Migration Kit. When Claude Code is opened in the kit, it reads an operating manual, which is the file `CLAUDE.md`. For a walk through the six migration steps, there is a Claude Code skill, stored in the `skill/` directory. The kit's listing shows both:

```
skill/           a Claude Code skill that walks the six steps
CLAUDE.md        the operating manual Claude Code reads when opened here
```